**Handover letter: running a Claude API latency search on a bulk job**

You are inheriting the nightly job that sends thousands of items through the Claude API, along with the measured latency search we planned for it. In that kind of search, many speed changes are compared on an eval, always alongside the baseline, which is the current setup. Four things will shape your first week.

Start by running the current setup twice on the same tasks. You get three things from that one effort: noise figures for the numbers in the decision rules, input for pricing the plan, and input for the eval check that precedes any search.

Look next at whether today's setup clears the quality bar. If it falls short, your first task changes. Find a configuration (a combination of model, effort and thinking) that does clear the bar, and treat it as the baseline for all the work that follows. Agree on this handling when you write the rules, before comparisons begin.

Concurrency needs care on a bulk job. Choose a total concurrency before the first comparison and leave it unchanged for the entire search. The exception applies when the lever under test is concurrency itself, or the number of items per request. In that case, time the whole job at the concurrency production uses.

Finally, decide whether to set tasks aside for the final re-run, the fresh pass whose numbers get reported. Split the tasks only if the reserved set and the remaining set each hold enough tasks for the percentile you chose. If either would be too small, do the re-run as a fresh pass over the same tasks and state that plainly in the report.